**Q: We haven't hooked up any of our systems yet. Am I right that we can still use Claude's Customer Support plugin without integrations?**

You are right. Users of the Customer Support plugin for Claude can provide context manually and use the plugin's built-in frameworks instead of connecting tools. Connections do add something, though: according to the plugin's marketplace listing, the richest experience comes from connecting four kinds of system. These are your support platform, your CRM (customer relationship management system), your knowledge base and your project tracker. The `/research` command, for example, looks up answers across whichever tools you have connected.